`allowedMcpServers` is a Claude Code setting whose effect changed in version 2.1.337: it no longer blocks Claude Code's own Artifacts server. Two other controls were left as they were. The `deniedMcpServers` setting still blocks the Artifacts server, and so does the organization's Artifacts setting. Claude Code is Anthropic's agentic coding tool.